Kwame writes an MCP server for a recipe site, and one tool asks the host application to generate short dish descriptions. He would like to state a preference for a family of models, but he is unsure whether he must spell out a full, exact model name for the preference to count.

He does not have to. Asking the host to run an LLM call on the server's behalf is called sampling, and according to the server-capabilities reference of the `build-mcp-server` skill (in the `mcp-server-dev` plugin of anthropics/claude-plugins-official), model preference hints in sampling are substring-matched. The example given is the hint `"claude-3-5"`, which matches any Claude 3.5 variant. A partial name is therefore enough to cover a family. Sampling as a whole still requires client support, so Kwame's server should check `clientCapabilities.sampling` before sending the request.